**Should my Inference hooks server let unsigned requests through so the connection test can pass during setup?**

No, the test needs no exemption. A Claude Enterprise organization has to have a signing secret to enable Inference hooks, and the setup flow creates it ahead of the first test. From then on Anthropic signs every request to your AI security server, **Test connection** included, so reject whatever arrives without a signature.

One legacy case differs. An organization that turned on Inference hooks before the secret became mandatory goes on sending unsigned requests until its administrator generates one. If yours is in that position, accept unsigned traffic only until the administrator confirms that the secret exists, and start rejecting it at that point.